Thirty days is the availability period stated for Zoom's Quality of Service data, far shorter than the 12 months given for meeting and webinar reports. The figure comes from the Usage Reporting & Analytics guide in the Zoom plugin for Claude, found at `partner-built/zoom-plugin` in the `anthropics/knowledge-work-plugins` repository. Its Data Retention Notes list this data under the abbreviation QSS.